Setting `applies_to_all_workspaces` to `true` enables a Workload Identity Federation rule on Claude Platform in every workspace of the organization, in place of naming a single one. The field is a boolean and serves as the alternative to `workspace_id`: a create request needs one or the other. When a rule is enabled for all workspaces, the token exchange request to `POST /v1/oauth/token` must then include its own `workspace_id` to say which workspace the minted token is scoped to.